Likely outcome, strength of the defense and its weaknesses are questions a clinic student answers personally, in an otherwise empty `[STUDENT CONCLUSION: ...]` block. Applying the rule to the facts is also the student's job. A `[STUDENT ANALYSIS: ...]` block only lists the relevant facts and raises state-specific points, for instance whether the client had to give written notice or put rent in escrow. Both blocks come from `memo`, the case analysis skill in Anthropic's Claude for Law School Clinics (legal-clinic) plugin.